A backup archive from a wedding-planning app was shared by link with the wrong people, and it held several secrets at once. The developer has drawn a flowchart that picks the single worst exposure and handles only that branch.

The flowchart needs to become a checklist. The app uses a research preview MCP tunnel in Claude Enterprise, and for a tunnel whose page says "Use connect tokens for this tunnel" or shows a **Beta token**, every case that applies is followed:

* **Beta token:** an Owner rotates it, disconnecting its tunnel clients, and contacts the Anthropic account team.
* **Tunnels API key, cluster, host or Owner's account:** an Owner revokes each active key, then follows the compromise procedure, the exposed-key case, or both in that order.
* **Anything else:** follow the compromise procedure if a compromise case applies, otherwise the leaked-token steps.

An archive touching all three triggers all three.